# Comparison: included servers and alternatives in the product-management plugin

Anthropic's product-management plugin, in the repository `anthropics/knowledge-work-plugins`, divides connected tools into ten categories: calendar, chat, competitive intelligence, design, email, knowledge base, meeting transcription, product analytics, project tracker and user feedback. Each category's placeholder is its name in lowercase with `~~` in front, as in `~~calendar` or `~~user feedback`. For each one, the plugin includes at least one MCP server (a connector for a tool) and names other products as options.

Four categories show how the lists differ:

| Placeholder | Included | Other options |
|---|---|---|
| `~~calendar` | Google Calendar | Microsoft 365 |
| `~~email` | Gmail | Microsoft 365 |
| `~~design` | Figma | Sketch, Adobe XD |
| `~~product analytics` | Amplitude, Pendo | Mixpanel, Heap, FullStory |

Calendar and email follow the same pattern. Each has a single included server, Google Calendar in one case and Gmail in the other, and both name the same alternative, Microsoft 365.

Design also has a single included server, Figma, but its list of alternatives has two entries, Sketch and Adobe XD.

Product analytics is the broadest of the four, with five named products. Amplitude and Pendo both come as included servers, and the plugin lists Mixpanel, Heap and FullStory as other options. A team on Pendo therefore uses an included server, while a team on Heap uses a listed alternative for the same `~~product analytics` placeholder.